Granting new delegate access on a mailbox through the Zoom Mail API is a POST to `/emails/mailboxes/{email}/settings/delegates` (`grant_mailbox_delegate`), and a GET there lists the delegates (`list_mailbox_delegates`). Revoking existing access is a DELETE on `/emails/mailboxes/{email}/settings/delegates/{delegateEmail}` (`revoke_mailbox_delegate`), while GET on that longer path returns the specified delegate (`get_mailbox_delegate`). The Zoom plugin's Mail reference files these four operations under the tag Settings.Delegates.